On Monday, Lucas's prototype client worked with a teammate's server. By Thursday the two disagreed about message contents. Both had implemented the same early-stage Model Context Protocol (MCP) add-on, each reading whatever the repository contained on the day they started.

The add-on is an Experimental MCP extension, and two revisions of an Experimental extension need not be compatible. The ground rule for implementers is to pin to a tag or commit. Lucas and his teammate should pick one tag or commit of the extension's repository and build both sides against it instead of following the latest text.

Pinning does not guarantee that the extension survives. MCP's Core Maintainers retain oversight of experimental extensions, including the ability to archive or remove them, so Lucas should allow for the design disappearing altogether.